Restaurants send their menus to a food-ordering startup as PDF files, and the app is supposed to draw an outline around each dish. The developer passes the files to Claude through PDF support, the Claude API feature that accepts PDF documents, and no scale factor she tries makes the outlines fit.

With PDF support, pages are rasterized (turned into pixel images) on the server, at dimensions the developer does not control. Coordinates measured on those images cannot be reliably mapped back to the page.

The workable route is to render each menu page to an image in her own code and pre-resize it to the size Claude would process for the model's tier: within 1,568 px and 1,568 visual tokens on the standard tier, or 2,576 px and 4,784 tokens on the high-resolution tier. Sent as an image, that page yields pixel coordinates matching her file one-to-one.